`block.text` returns the text of a content block in a Claude API response handled by the Anthropic Ruby SDK. The blocks are found in `message.content`, where `message` is the result of `anthropic.messages.create`, and you read the text after confirming that `block.type == :text`.

```ruby
anthropic = Anthropic::Client.new
message = anthropic.messages.create(
  max_tokens: 1024,
  messages: [{role: "user", content: "Hello, Claude"}],
  model: :"claude-opus-5-6"
)

message.content.each do |block|
  puts block.text if block.type == :text
end
```

`model` also accepts the constant `Anthropic::Model::CLAUDE_OPUS_5_6` in place of the symbol.